**If Anthropic ships a new Claude product next month, will my Inference hooks server need an emergency patch?**

It shouldn't, provided it tolerates values it hasn't seen. Inference hooks, available only to Claude Enterprise organizations, send requests to your AI security server, the HTTPS service that returns allow or deny verdicts. Three fields can gain new values:

* `source.application` is an open string. Your server must not reject a request because the product name is unfamiliar.
* A content block in `messages` can carry a new `type`. Only `type` is guaranteed on such a block. Your policy may inspect any other fields that are present, but it must not reject the request over the unknown type.
* `source.client` might gain new values. Treat one you don't recognize as `null`.